A finance operations lead built an invoice-matching plugin and knows that a dozen colleagues have it. What she cannot tell is whether it ran twice yesterday or two hundred times. Headcounts do not show volume.

Get Plugin Usage in the Claude API does. She requests `GET /v1/organizations/analytics/plugins` with the `date` parameter set to a UTC day in YYYY-MM-DD format, using an API key that has the `read:analytics` scope. In the row for her plugin, `invocation_count` is the number of plugin invocations on that day. It counts the invocations themselves, whereas `install_count` and `distinct_user_count` in the same row count distinct users. Data typically arrives with a 1-day lag and may be revised by a few percent over the following days, so yesterday's figure can still shift slightly.